**We've always scored our evals with string matching. Now we're building a general chat assistant on Claude, and I figured the same approach would carry over. Will it?**

Not for open-ended questions. The Claude Cookbook recipe "Building evals" (March 3, 2024) takes up this case, a series of open-ended questions for a general-purpose chat assistant, and says that the answers can be varied and cannot be graded with code. A request to design a workout, for example, has no single string to match.

Human grading is one way to score such answers: a person reads the output, compares it to the golden answer (the reference for that question) and assigns a score. The recipe warns that this method is slow and expensive, particularly for a large eval. It also offers model-based grading, where Claude scores the answers from a grader prompt.